"Can we stop any one recruiter from running up a huge bill?" The question came from the operations director of a staffing agency on Claude Enterprise, and the agency's developer first thought of labeling each recruiter's claude.ai projects with a name and watching the totals in reports.

Those labels are project tags, a beta Claude Enterprise feature, and they solve a different problem. A project tag such as `cost_code` set to `CC-4410` classifies usage and cost so that reports can group it by cost center or another code. Setting a spend limit on each member of the organization is the job of the Spend Limits API, so the developer builds the per-recruiter ceilings there. Project tags stay useful to the agency for another purpose, such as charging spend back to its branch offices.